**Rollback of self-hosted Claude Managed Agents to 0.17.0: server-side only, or do client apps need changes too?**

Clients can need a change. Releases 0.17.0 and earlier can refuse the `self-hosted-2026-12-01` beta, so any client that sends it may be turned away by the release you are returning to. Take that beta out of your clients, and do it while they're stopped. The rule applies whenever the target is 0.17.0 or an older release, so check which version you are going back to and then check each client for that exact beta name before you start it again.